**Has anyone here already talked to this founder?**

A principal has found a promising logistics software company and is about to write to its founder. He half remembers a colleague mentioning the name last spring, and he doesn't want to introduce the firm twice.

The `deal-sourcing` skill, in the private-equity plugin of Anthropic's anthropics/financial-services repository, handles this in Step 2, the CRM Check. A CRM is the firm's record of its relationships, and the check is done before any outreach. The skill tells Claude to:

- search the user's Gmail for prior correspondence with the company or founder
- search Slack for internal mentions or prior discussions about the target
- ask the user: "Have you or your team had any prior contact with [Company]?"
- flag existing relationships, prior passes, or known context

The step thus combines two searches with a direct question to the user, so the principal's own recollection is part of the check.